**Retiring a self-built container for model-written scripts**

To analyze solar panel output, an energy-monitoring company lets Claude on Amazon Bedrock write Python, then runs it in a container the team patches itself. A second script turns the results into slides, and a spreadsheet tracks usage by hand.

Migrating to Claude Platform on AWS, which Anthropic operates and customers access through their AWS account, covers each of these pieces:

- **Code execution** runs in Anthropic's managed sandbox, in place of the team's container.
- **Agent Skills** handle document generation for PowerPoint, Excel, Word and PDF.
- **The Claude Console** provides quota visibility and usage analytics.
- **Direct Anthropic support** comes with the platform.

The move is a real migration: the base URL becomes `aws-external-anthropic.{region}.api.aws`, model IDs change, and inference and resource requests need the `anthropic-workspace-id` header.